**Sorting an inventory into the right columns**

An animation studio's developer is compiling a list of everything the studio has in Claude: writers' chats, story projects, API keys, an identity for the render-notes script, and several batches. He has it all in one flat column and can't tell which admin to ask about which item.

The items divide by organization type:

- A **Claude Enterprise organization**, for Claude apps such as claude.ai, holds members, chats, projects and files.
- A **Claude Console organization**, for building with the Claude API, holds members, service accounts (identities for programs), Developer API keys and workspaces. Its files, batches and limits sit inside those workspaces.

Chats and projects go in the Enterprise column. The keys and the script's service account go in the Console column, and each batch gets a workspace name. Files can appear on either side, so he records where each one lives.